**What to write in the request to the identity team**

Hana, who builds a grant-application helper for a nonprofit, has no admin rights in the identity provider. She has to tell a colleague exactly what to change so that people can sign in to the browser console of their self-hosted Claude Managed Agents server.

Her request names one application, the one already registered for developers' terminal login, since the console signs people in through it. It asks for two changes, shown here for a server at `cma.example.com`:

- Add a second redirect URI: the server's HTTPS address with a trailing slash, `https://cma.example.com/`.
- Allow the origin `https://cma.example.com` for cross-origin (CORS) requests. This value has no trailing slash.

When the colleague reports back, Hana opens `https://cma.example.com/`, clicks **Continue with SSO**, and signs in to check the setup.